**Can Claude fix one line in a memory file, or does it have to rewrite the whole thing?**

Claude has editing commands as well as `create`. The Claude API memory tool, which keeps files in a `/memories` directory that persist between sessions, supports six commands in total:

- `view`
- `create`
- `str_replace`
- `insert`
- `delete`
- `rename`

Together they let Claude create, read, update and delete memory files, so an existing file can be updated through `str_replace` or `insert`. The memory tool is client-side, which means your implementation controls the storage that these six commands act on. The Python, TypeScript, Java and C# SDKs provide helper classes or functions for implementing that backend.